Noor, a front-end specialist at a design agency, has the meeting page ready but no server to sign join requests, and she would rather not write one from scratch.

Zoom publishes an official auth endpoint sample that produces the JWT signatures the Zoom Meeting SDK for Web needs. The Zoom plugin's zoom-meeting-sdk-web skill gives these setup commands:

```bash
git clone https://github.com/zoom/meetingsdk-auth-endpoint-sample --depth 1
cd meetingsdk-auth-endpoint-sample
cp .env.example .env
# Edit .env with your SDK Key and Secret
npm install && npm run start
```

Noor clones the repository, copies `.env.example` to `.env`, adds her SDK Key and Secret to `.env`, then installs and starts the server. A backend like this is required for both Client View (full-page) and Component View (embeddable), and it keeps the SDK Secret out of frontend code, where it must never appear.